**From 64.5 seconds of blank screen to 4.2**

A long Claude API reply left the screen empty for 64.5 seconds unstreamed. Streaming with the thinking `display` at `"omitted"` brought that to 26.3 seconds, and `"summarized"` to 4.2, a further 22.1 seconds sooner. First answer text came at 26.3s and 25.1s, and completion at 64.5s and 58.2s, gaps attributed to variation between runs, since displaying thinking isn't expected to alter answer time. These were the memo test results in the Latency Optimization guide that the Claude Cookbook published on November 2, 2026.